"Transparency log" is Anthropic's name for the verifiable record behind Access Transparency on Claude Platform. With signed checkpoints (short signed statements that commit to the log's contents) and Merkle proofs from the Compliance API, an organization can cryptographically verify that no Access Transparency event was removed or altered after being committed. The feature is in beta, so its endpoints and response shapes can change. It is provided for information and is not designed or certified to satisfy any security, privacy or regulatory requirement. Each customer is responsible for determining whether it fits their own obligations.